**The one-time code in Linked billing**

The one-time code is what your back end exchanges, in the final step of linking, for a connection to a customer's Claude organization. It is good for 5 minutes. In Claude Platform's Linked billing beta, the exchange fails with `unauthorized_client` when the OAuth app has no default workspace, the workspace where requests with customers' access tokens run. This refusal leaves the code unspent: set the workspace, then send the same code again before its 5 minutes are over.